**An agent created with a filename for a prompt**

A market-research team creates a Claude Managed Agents agent from the shell with `--system @./prompts/researcher.txt`. When they retrieve the agent, its system prompt is that path and contains none of their instructions.

In Anthropic's `ant` CLI, `@path` means "replace this with the file's contents" inside stdin bodies and structured flag values. On plain scalar flags it is not reliable. Some send the value exactly as written, including `--system` on `beta:agents` and `--content` on `beta:memory-stores:memories`.

To load a file into one of those fields, set the field in a stdin body and keep the other values as flags:

```sh
ant beta:agents create --name "Researcher" --model '{id: claude-sonnet-5-6}' <<'YAML'
system: "@./prompts/researcher.txt"
YAML
```

`ant` merges the body with the flags. Quoting the heredoc delimiter as `'YAML'` turns off shell expansion inside the body.